Collecting the answers from a finished Claude API Message Batch in Ruby means iterating over a stream of entries with a block. Developers who guess at the method name often reach for `results`, but the Ruby SDK offers no such method on `batches`. Pass the batch's ID to `results_streaming` instead, and chain `.each` onto the call.

```ruby
types = []
client.messages.batches.results_streaming(batch.id).each do |entry|
  types << entry.result.type
end
```